A translator-assistant agent for a publishing house works from an uploaded manuscript, a saved glossary, and a repository of style rules. Its developer wants to cut network access sharply but fears the agent will lose those materials, so she is about to add `github.com` to the permitted hosts as a precaution.

That entry is unnecessary. In Claude Managed Agents (beta), the files, memory stores, and GitHub repositories that you attach stay available to the agent regardless of `allowed_hosts`, the list of hosts that a cloud environment with `limited` networking opens to code in the sandbox. The manuscript file, the glossary's memory store, and the style repository need no entries. Leaving the extra host out also helps security, since a prompt injection could use any host the sandbox can reach to copy files out.